A marketing team spends its day in chat, and its lead wants colleagues to drop in a data file and keep asking follow-up questions without opening another tool. The slack_data_bot cookbook for Claude Managed Agents builds that arrangement. It wraps the data analyst agent, which turns a CSV into a narrative HTML report with charts, in a Slack bot.

A user @mentions the bot with a CSV attached. Replies continue the same session, so a follow-up question belongs to the existing conversation. The cookbook demonstrates three ideas: sessions as conversations, using one's own app as the interface, and resuming sessions. The example bank of the launch-your-agent skill recommends it as a reference for founders productizing an agent inside a chat surface.